The ad-manager skill in Anthropic's Small Business plugin addresses ad accounts that run with no pixel and no conversion event, where clicks are the only signal. Claude is to say plainly that nobody, including the platform, can tell what the ads produced. Comparing cost per click across campaigns shows which creative got attention and nothing more. The first recommendation is to fix tracking, ahead of any budget change, because otherwise every later recommendation rests on nothing.